**Telemetry that has to pass through a proxy**

Kwame runs the platform team's monitoring. His network sends outbound traffic through a proxy, his telemetry collector expects client certificates, and he prefers Claude Code to skip optional network calls.

Two Claude Code releases cover his setup. Version 2.0.17 (October 15, 2025) added `HTTP_PROXY` and `HTTPS_PROXY` support for OpenTelemetry, so Kwame sets those variables for his proxy. The same release made `CLAUDE_CODE_DISABLE_NONESSENTIAL_TRAFFIC` also disable release notes fetching, removing one of those optional calls.

The certificate requirement had been handled earlier. Claude Code 1.0.126 (September 26, 2025) added mTLS (mutual TLS) support for OpenTelemetry exporters, specifically the HTTP-based ones. That version also enabled the `/context` command for Bedrock and Vertex, which helped Kwame's developers on those platforms.